**Q: Can Claude actually do things on a website for me, or does it only read text that I paste into the chat?**

It can act on the page if you use Claude in Chrome. This is an extension that you install in the Chrome browser, and it lets Claude interact directly with web pages on your behalf. Claude can read the content of a page, click on things, type, and navigate around sites. A typical use is getting ready for tomorrow's meetings: Claude reads your calendar and email directly in Chrome, so you don't need to copy meeting details or messages into the conversation.